Vendor portals, internal dashboards and forms behind a login are reachable by someone who is signed in. To have Claude work on such pages, a person needs a mode that moves through their logged-in browser and opens pages as them. Claude Chat lacks that ability. It is a capability of Claude Cowork, and it depends on one condition: Claude in Chrome must be connected.